`sessions.events.stream` and `sessions.events.list` deliver grading events in Claude Managed Agents (beta) along with everything else a session emits. When a session runs an outcome, a task that a separate grader scores against a rubric, three extra event types appear: `span.outcome_evaluation_start`, `span.outcome_evaluation_ongoing` and `span.outcome_evaluation_end`. They sit among the regular `agent.*` and `session.*` events, so following the grader takes no separate channel.